**Q: I've never interviewed anyone before. How does Anthropic's job-post-builder skill suggest I start my questions, and what do I say when I want more detail from an answer?**

The interview guide reference in the job-post-builder skill, part of Anthropic's small-business plugin, offers three stems for behavioral questions:

- "Tell me about a time you...", finished with a specific situation relevant to the competency
- "Describe a moment when you had to...", finished with a challenge
- "Walk me through how you...", finished with a process or decision relevant to the role

To go deeper, use any of its follow-up probes: "What was the outcome?", "What would you do differently?", "Who else was involved and what was your specific role?" and "What was the hardest part?"